**Must I write the transcript-review prompt from scratch?**

*I'm sold on having Claude review our Managed Agents sessions offline, but I don't know what to put in the prompt or how to wire it up. Is there a worked example?*

There is. The Claude Cookbook has a security review recipe for this purpose:

```
https://platform.claude.com/cookbook/managed-agents-cma-agent-security-review
```

It supplies three things: a review prompt, setup steps and working code. The result is an offline reviewer, meaning a job that you run separately from the reviewed sessions, in which Claude reads each session's events once they are written and flags behavior beyond the agent's grant. The reviewer is optional, and Claude Managed Agents itself is in beta.